Security posture activities in the Anthropic Compliance API can be stored in the format of the Open Cybersecurity Schema Framework (OCSF), an open schema for security events. Anthropic defines the mapping, and you apply it in your own pipeline once an activity has been read and before it is stored. The mapping uses OCSF 1.6.0. Anyone validating against a different version needs to check the mapped attributes against that version.